Holding back on consults is sensible during research and lookup, yet on coding work it costs quality. That cautious pattern belongs to Claude Haiku 4.5 when it acts as executor (the model doing the task) under the default guidance of the Claude API's advisor tool, a beta feature of type `advisor_20260301`. A call rate that is already about right, with nothing added to the prompt, is what Anthropic reports as typical of Opus-family executors.